Two engineers resigned from a ferry operator in the same month. The operations lead assumed that the Claude API secret they had set up for the delay-announcement writer would lapse when they left. It didn't, and announcements kept appearing.

The secret is a legacy workspace key, the type created with **Linked account** set to **Not linked**. It acts as no one, so the departure of the people who set it up has no effect on it. It works in the workspace where it was created.

Replacing it gives the ferry operator better security and observability. Personal keys and service account keys are tied to an identity and don't outlive their owners. For unattended code like this writer, Workload Identity Federation fits if the workload has an identity provider. Otherwise a service account key fits, and it keeps working when any one person leaves.